Better codebase understanding, smarter similarity detection and richer git history analysis are the areas where Greptile puts the engineering time that would otherwise go to maintaining agent harness infrastructure. Greptile builds AI agents that review pull requests. Its CEO, Daksh Gupta, reported faster shipping, far greater cost effectiveness and a deep focus on specialized tooling, and in Anthropic's case study he credited those gains to the Claude Agent SDK.